**How to Set Up the Commercial Counsel Plugin**

The Commercial Counsel plugin (`commercial-legal`) in Anthropic's claude-for-legal repository learns how a contracts team works through a cold-start interview on first use. These steps cover that setup.

1. **Start the interview.** It is conversational and takes about ten minutes. The same command re-runs it later.

```
/commercial-legal:cold-start-interview
```

2. **Choose a playbook side.** Early on, the plugin asks whether to build a sales-side playbook, a purchasing-side playbook or both. Sales-side means that you are the vendor selling your product or service, usually on your paper. Purchasing-side means that you are the customer buying from vendors, usually on their paper. Nearly every playbook position flips with this answer, including liability caps, indemnity direction, termination rights and IP ownership, which is why it matters up front.

3. **Describe your practice.** The interview asks about your playbook positions, your escalation rules and the thing that makes you groan when it hits your desk.

4. **Share signed agreements.** Provide 5-10 recent ones so the plugin can see your positions in practice. More is better, and 20 gives a clearer pattern.

5. **Build the second side if you chose both.** Setup builds sales-side first. Afterward, run:

```
/commercial-legal:cold-start-interview --side purchasing
```

The configuration then holds both playbooks in parallel, and the review skills check which side applies before reading the playbook.

The interview writes what it learns to this file:

```
~/.claude/plugins/config/claude-for-legal/commercial-legal/CLAUDE.md
```

It is a plain-English document about your team, and every other skill in the plugin reads it before doing anything. To change it, you edit the document, not a config file.